QuickStart, the "AI-powered accounting" plugin for Claude, lists 24 tools on its marketplace page. Judging by their names, the tools cover records (such as `create_record`), reports (such as `run_report`), preferences (such as `set_preferences`), attachments (such as `list_record_attachments`), notifications (`notifications`), a to-do list (`todo_list`) and support requests (`submit_contact_support_request`).